How conservatively or aggressively the litigation-legal plugin calls a matter's risk tier depends on one sentence given at setup, describing the company's approach to litigation. That risk appetite answer feeds `/matter-briefing` and `/portfolio-status`. Next comes a default 3×3 of severity against likelihood, where severity bands use dollar and non-dollar triggers. Counsel who have not articulated bands are met with: "Fair. A lot of counsel don't. Want to sketch now, or leave the default?" Both questions sit in Pillar 1 of the `/cold-start-interview` in-house path in anthropics/claude-for-legal.